# How to put a backdrop behind the conversation in the Desktop app's Code tab

A Claude Code mod (a plugin with code) sets a backdrop with `$.theme.set`, draws it at the `Backdrop` render site, and removes it with `$.theme.clear()`. Both calls need Claude Code v2.1.319 or later, and the JavaScript below needs v2.1.323 or later. Backdrops aren't drawn in the terminal.

```javascript
export function register(on) {
  on('session.start', async ($, e, next) => {
    await $.theme.set({ backdrop: { scene: 'night-sky' }, overrideColorScheme: 'dark' })
    await $.command.register({ name: 'plain', description: 'Take the backdrop off' })
    return next(e)
  })

  on('ui.render', { component: 'Backdrop' }, async ($, e, next) => {
    if (e.props.plugin !== $.plugin.name || e.props.scene !== 'night-sky') return next(e)
    const { Box, Text } = $.ui.resolve(e)
    return Box({ backgroundColor: 'blue', children: [Text({ children: ['Night sky'] })] })
  })

  on('command.run', { command: 'plain' }, async ($) => {
    const cleared = await $.theme.clear()
    return { text: cleared.reason }
  })
}
```

1. Set the backdrop in `session.start`. A reload of the mod doesn't keep it, and neither does `--resume`. The `scene` value is a name you choose for the backdrop that your hook draws.
2. Guard the render hook. It runs for every mod's backdrop, and another mod can pick the same scene, so compare the plugin name as well as the scene.
3. Offer a way out. The `/plain` command returns the `reason` from `$.theme.clear()` as its text.
4. Save the mod under `~/.claude/skills/` and start a new local session in the Desktop app's Code tab.
5. Run `/plain` at the prompt. For a mod named `night-sky`, the transcript shows `night-sky: the theme is cleared`.

If you draw the backdrop with an `Svg` element and it is blank in the Desktop app, compare its markup with the backdrop `Svg` limits.